A chess-coaching app tuned its agent's effort level, then swapped in another model for one trial session by sending just the model ID. The trial turned out not to be running at the tuned level.

That follows from how Claude Managed Agents (beta) handles `model` inside an `agent_with_overrides` object, the per-session override form of `agent`. The override replaces the agent's whole `model` object, and `effort` is part of that object. The agent's own `effort` is therefore not carried over. An override like `{"id": "claude-sonnet-5-6"}` has no `effort`, so the session uses that model's default effort level.

To run the trial at a particular level, set `effort` inside the override's `model` object, next to `id`. Choose a level that the overriding model supports, because an unsupported level returns a 400 error.